Who gets to say yes? Hana, an operations lead at a logistics firm, has a Claude Code mod that asks before certain tool calls, and she wants to restrict where the approval can come from. She also wonders what happens when nobody is available to answer.

A mod's answer to a `tool.check` event can carry this setting:

```
decider: "person"
```

Once the answer includes `decider: "person"`, only two things can approve the ask: the permission dialog or a host's callback. Where nobody can be asked, the call is refused, and the refusal comes with the mod's reason. For Hana, that means an ask marked this way does not go through when there is no one to put it to, and the reason her mod supplied is the one attached to the refusal.